**Letting the trap run after the hook's final command**

Converting a failure to exit 1, which keeps a session's spawn retryable, only works if the hook's shell is still there to run its trap:

```bash
trap 'rc=$?; [ "$rc" -eq 0 ] || [ -n "${PERMANENT:-}" ] || exit 1' EXIT
```

The final command of a shell `spawn-runner` hook therefore has to run as an ordinary command. That hook starts on-demand runners in Claude Code self-hosted environments, available to Team and Enterprise plans in public beta. The prefix to leave off is `exec`, which swaps out the shell and skips the trap.